A solutions architect is writing internal notes for a team that processes insurance forms. She needs the exact names of the tools Claude would gain for working on individual files.

The LlamaParse plugin in the Claude marketplace, which connects Claude to the LlamaParse document service, includes seven document-processing tools:

- `parseFile`
- `parseWithLiteParse`
- `extractFile`
- `generateExtractionConfig`
- `classifyFile`
- `splitFile`
- `estimateFileComplexity`

Several names echo capabilities that the listing describes: parsing whole documents into markdown, JSON, or HTML, extracting defined schemas of information, classifying documents into known types, and splitting pages into pre-defined sections. LiteParse, which appears in the name `parseWithLiteParse`, is the open-source parser from the same makers. She also notes that the plugin requires a LlamaParse account.